An event-catering back office gives Claude tools for menus, staff rosters, suppliers, vans and invoices. Pricing one banquet takes dozens of tool calls and feels slow. The catalog has also grown so large that the developer hand-picks a subset for each request.

These are separate problems, and two Claude Platform features that launched in beta on November 24, 2025 handle one each.

Programmatic tool calling lets Claude call tools from within code execution. It reduces latency and token usage in multi-tool workflows, which suits the banquet quote with its many lookups.

The tool search tool lets Claude discover and load tools on demand from large tool catalogs, so the hand-picking logic can be retired.

As of February 17, 2026, neither programmatic tool calling nor the tool search tool required a beta header.